A circuit breaker in Inference hooks changes how requests are treated once a Claude Enterprise organization's AI security server has failed in a sustained way, with the failures attributable to that server. After the breaker trips, Anthropic no longer contacts the server. Every request instead follows the organization's failure handling setting, which either blocks requests or allows them without inspection. The breaker can reset automatically when the server is returning verdicts again.